One link, https://www.anthropic.com/document/claude-sonnet-5-5-system-card, opens the system card for Claude Sonnet 5.5. The card covers two subjects together: the safety evaluations of the model and the decisions made about deploying it. Claude Sonnet 5.5, called `claude-sonnet-5-5` on the Claude API, was released on September 28, 2026 and is now a legacy model that remains available. Its system card is hosted on www.anthropic.com, whereas the model's pricing, versioning and deprecation references are on platform.claude.com.